# How scope changes the work of deploying a replacement key

Every personal key and service account key on Claude Platform has a scope, either a single workspace or the whole organization. A legacy workspace key works only in the workspace where it was created. When one of the newer key types takes over from it, the scope determines how much of the integration has to change.

## One workspace

The normal choice is the workspace that the old key belonged to. Requests can then leave out the `anthropic-workspace-id` header, and deployment comes down to replacing the secret. Integrations typically read that secret from the `ANTHROPIC_API_KEY` environment variable or from a secrets manager entry, so the edit usually happens in one of those two places.

## The organization

An integration that needs more than one workspace is the exception, and it calls for a key scoped to the organization. A new secret alone won't do in that case, because each Claude API request must also name a workspace in the `anthropic-workspace-id` header. The Python SDK can attach the header to every request from a client:

```python
workspace_client = Anthropic(
    default_headers={"anthropic-workspace-id": "wrkspc_01AbCdEfGhJkLmNpQrStUvWx"},
)
```

A Claude API request that omits the header gets a 400 `invalid_request_error`. Admin API requests are different: they refuse the header, so it stays out of them.

## Checking the deployment

Under either scope, the old key goes away in two stages. Disable it on the API keys page in the Claude Console (`platform.claude.com/keys/api-keys`), and watch whether requests still succeed. Delete it only after they do. Deletion is permanent, while a disabled key can be switched back on with **Re-enable**, except while **Allow creating new API keys** is turned off.